**Keeping a credit token when leaving Claude Sonnet 5.5**

A credit token, which redeems fallback credit on a retry, survives one thinking fix and not the other. Dropping the `thinking` field preserves it, provided that the declined request had sent `server-side-fallback-2026-07-01`. Replacing the value with a type that the fallback model accepts makes the setting valid, but the token doesn't survive. One of the two fixes is needed whenever the original request used the following setting, which no model except Claude Sonnet 5.5 takes:

```json
"thinking": {"type": "between_tools"}
```